Carrie Rollwagen, an SVP at Infomedia, a 35-person web firm, built a two-hour internal Claude training after the Birmingham workshop of the Claude SMB Tour, Anthropic's series of free sessions for small businesses. As of Anthropic's September 10, 2026 article by Lina Ochman, the training had filled four times and had moved staff from administrative work into creative roles without shrinking the team.